**Plan sign-off checklist for lowering the cost of a Claude-powered app**

Complete this checklist before round 1 of an eval-driven cost-reduction search. It records the adoption gates, the three tests that decide whether a candidate change replaces the incumbent (the configuration currently in place). A candidate may be a prompt edit, an effort cut or a model swap.

- [ ] **The adoption rule is written down.** A candidate is adopted only when all three gates pass. Two out of three is a rejection.
- [ ] **The quality band is named.** State how close the candidate's held-out score must stay to the incumbent's score. The band is fixed before anything runs.
- [ ] **The cost margin is registered.** The candidate has to be strictly cheaper, by more than this margin.
- [ ] **The pricing basis is stated.** Record which price sheet applies, whether figures are cache-adjusted, and whether rates are promo or standard. The cost margin is measured at this basis.
- [ ] **Each candidate carries a predicted mechanism.** The proposal says why cost should fall, and that reason must be visible in the measurements. An edit described as removing duplicate lookups has to produce fewer tool calls. A smaller bill alone does not satisfy this gate.
- [ ] **The headline number is identified in advance.** It comes from the final joint confirm, Step 5 of the search order, which tests the full model, prompt and effort configuration against these same three gates.

The last item keeps per-round selection scores out of the headline. A search makes three selections in sequence, and each is made on the very data that chose it, so together they overstate the combined win.